Mid-conversation system messages reach Claude Platform on AWS through two APIs. With the Messages API, the developer appends a message whose `role` is `"system"` to `messages` where the instruction should begin. With Managed Agents, the developer sends a `system.message` event, which governs that turn and every later one; the agent's own `system` field cannot change during a session. Both APIs carry the status Available on Claude Platform on AWS, and their lists of supported models are identical.